**Staging and production workspaces: one prompt cache or two?**

*I assumed Claude prompt caches were organization-wide. I warmed one from our staging workspace, yet production wrote a fresh entry for the same prompt. Bug?*

That is expected on some platforms. A prompt cache entry is a stored prompt prefix that later requests can reuse, and how far it is shared depends on where you call Claude:

- **Claude API, Claude Platform on AWS, Microsoft Foundry:** caches are isolated between workspaces as well as between organizations. Each workspace builds a cache of its own.
- **Claude Models on Google Cloud (Google managed), Amazon Bedrock:** isolation is by organization only.

On the first group of platforms, requests from staging cannot warm the cache for production. The production workspace has to write the entry itself.